Getting documents to sound like their author can start with letting Claude study past writing, reached through connected tools or existing files, and store its findings as a reusable skill. A lighter fix is a prompt or project instruction such as "use plain, straightforward, direct language." Anyone relying on memory should also look now and then at the writing preferences saved there. Anthropic suggests these steps for Claude Cowork because each model has default habits, and Claude Fable 5 may write more tersely or be harder to follow as sessions get longer.